**What each Python desktop method reads and hands back**

A base64 PNG of the screen goes back as `BetaScreenshotResult(data=data, media_type="image/png")`, and the pointer's location as `BetaComputerCursorPositionResult(x=x, y=y)`. Typing uses `input.text`; a key press uses `input.text` with `input.repeat or 1`. Constructor options are forwarded through `super().__init__(**options)`, and shutdown begins with `super().close()` so in-progress calls aren't left using a closed desktop. These methods, whose input types come from `anthropic.types.beta`, belong on a subclass of the beta class `BetaAbstractComputerToolset20260801` from `anthropic.tools.computer` in the Claude Python SDK. Here `self.display` is your own wrapper:

```python
def key(self, context: BetaToolsetCallContext, input: BetaComputerKeyInput) -> None:
    self.display.press(input.text, input.repeat or 1)

def close(self) -> None:
    super().close()
    self.display.close()
```